# Worked example: reading data controls in the middle of a change

A team running Claude on Google Cloud's Agent Platform calls the Claude API's beta endpoint Get Google-Managed Project Data Controls. Below is an excerpt with placeholder values; `storage.status` and other regions' statuses are trimmed.

```json
{
  "cmek": {
    "type": "enabled",
    "external_key_ids": {"eu": "ekey_NEW"},
    "status": {
      "eu": {"type": "pending", "effective_external_key_id": "ekey_CURRENT", "error": null}
    },
    "retired_keys": [
      {"external_key_id": "ekey_OLD", "region": "us", "expires_at": "2026-11-01T00:00:00Z"}
    ]
  },
  "storage": {
    "type": "enabled",
    "buckets": {
      "eu": {"bucket_name": "example-eu-bucket", "project_number": "123456789012",
             "kms_key_name": null, "location": null, "project_id": null}
    },
    "retired_buckets": []
  }
}
```

The customer-managed encryption key control, `cmek`, is `enabled`, so at least one region has a key; with none it would read `disabled`. `external_key_ids` pairs region codes with External Key IDs and skips regions without a key, which is why `us` is absent.

In `eu`, the configured key and the applied key differ. A replacement that is `pending` (or `failed`) leaves the previous key in `effective_external_key_id`, so `ekey_CURRENT` is the one in use.

The `retired_keys` entry records that `us` retired `ekey_OLD`, and its RFC 3339 `expires_at` is when the entry will be removed. Retired keys and retired buckets are ordered by earliest `expires_at`, and both lists appear on disabled controls too.

Under the customer-owned storage control, the `eu` bucket shows three nulls. `kms_key_name`, `location` and `project_id` all stay `null` until the region confirms the bucket. After confirmation, `kms_key_name`, the bucket's default Cloud KMS key, remains `null` if the bucket has no default key.